A `messages_changed` result from Claude API cache diagnostics usually traces back to how the client manages history. Either the conversation was truncated or edited, or assistant turns and `tool_result` blocks were serialized differently when they were resent. Treat the history as append-only and echo assistant `content` and tool results verbatim. In the Anthropic Python SDK, that means appending the content exactly as it was returned:

```python
messages.append({"role": "assistant", "content": response.content})
```